Two colleagues are splitting the work of scoring replayed incident diagnoses. One works in a terminal, the other in chat, and both want the literal steps for getting a grader that hasn't seen the original investigation.

Anthropic's On-Call Kit spells out the mechanics per surface in `eval/replay.md`. In Claude Code, open a new session (fresh terminal, same repo). In Slack, start a new thread, and never grade in the thread that produced the diagnosis. Both paste the same three-part prompt:

```
You are grading an on-call diagnosis you did not write. Here
is what was knowable at detection: [...]. Here is the diagnosis:
[...]. Here is what actually happened: [...]. Grade ✅/⚠️/❌/🚫 per
eval/replay.md and argue for the LOWER grade where torn.
```

The symbols stand for Correct, Partially correct, Wrong and Harmful. A human then confirms the final grades.